**I review access control for our platform team. Does self-hosted Claude Managed Agents 0.18.0 enforce the same permissions as the release we'd be leaving?**

Not all of them, and configuration files can't close the gap. Releases 0.18.0 and earlier ignore an environment's own list of hosts, and they ignore changes to what a role may do. Enforce those limits in your firewall or identity provider instead. If you run your own authorization service, these releases ask it only about whole resources, such as a memory store, and never about parts of one. A rule that denies just a part would never be consulted, so deny the whole resource before you roll back.